**Q: Claude Compliance API: how to enumerate Code Artifacts, and what's the scope?**

Use the endpoint named "List Code Artifacts":

```http
GET /v1/compliance/apps/code/artifacts
```

It lists the Artifacts owned by organizations under the parent organization. The other Code Artifact endpoints of the Claude Compliance API sit beneath the same path and take an `artifact_id`. `GET /v1/compliance/apps/code/artifacts/{artifact_id}/content` streams an Artifact's current content, `GET /v1/compliance/apps/code/artifacts/{artifact_id}/versions/{version_id}` streams the content of one version, and `DELETE /v1/compliance/apps/code/artifacts/{artifact_id}` permanently deletes the Artifact with all its versions, which cannot be undone.